At a four-person podcast studio, everyone uses Claude through the company's Team plan. The audio engineer has written a small tool that drafts show notes from episode transcripts, and he is about to ask for the company card so the tool can call the Claude API.

Before buying anything, the studio can look at what its subscription already provides. Claude Team plans include monthly API credits, as do Claude Max and Ultra plans, and claiming those credits is one of the ways to start using the Claude API.

The credits come from the plan. A new API account includes no free credits by itself, and the API has no free tier. Someone without a Max, Ultra, or Team plan can instead buy credits, $5 USD at minimum, on the Claude Console Billing page (`platform.claude.com/spending/billing`).